Is there a separate beta namespace to call when caching Claude prompt prefixes from Python or TypeScript? There is not. Examples that route through `client.beta.prompt_caching` (Python) or `client.beta.promptCaching` (TypeScript) are outdated. Both SDKs expose prompt caching through the regular method for sending messages, so the call to write is the following.

Python:

```python
client.messages.create(**params)
```

TypeScript:

```typescript
client.messages.create(/* ... */);
```